**My employer has rights to IP that I create. Can I still sign the individual CLA for k12-teacher-skills?**

You can if one of three conditions holds. In section 4 of the Individual Contributor License Agreement (CLA) v2.2 for Anthropic's k12-teacher-skills project, you represent that you are legally entitled to grant the license. Where an employer has rights to intellectual property you create that includes your Contributions, you also represent one of the following:

- You have received permission to make Contributions on behalf of that employer.
- Your employer has waived such rights for your Contributions to Anthropic, PBC.
- Your employer has executed a separate Corporate CLA with Anthropic.